**Questions and answers: building the tool-result message**

These answers apply to Claude API applications on models with preserved thinking, such as Claude Fable 5.2, Claude Opus 5.6, and Claude Haiku 5.5. Altering a message after it has been sent can invalidate the thinking that follows, so the user message with `tool_result` blocks should be final when it first leaves the application.

**Can a user's interjection ride along with the results?**
Usually it can. If the user types something while Claude works, append it as a text block following the last `tool_result`, before the message is sent.

**When is that not allowed?**
The message is restricted to `tool_result` blocks in two situations: Claude's turn also invoked a server tool that still has no result, or the turn relied on programmatic tool calling. Carry the text over to the next user message.

**A tool returned a huge log and a large image. When should they be reduced?**
Reduce them up front. Cutting the log or downscaling the image is fine ahead of the first send. Code that clears, shortens, or re-encodes content already in the sent history invalidates the thinking produced after that content.

**What if old results need to go later in the conversation?**
Use context editing, a beta feature enabled by the header `context-management-2025-06-27`. The request includes `context_management` with an edit of type `clear_tool_uses_20250919`, which clears old tool results along with any images they contain. The application does not modify its own copy of those messages.